# Worked Example: Filling In a Deck Check Report

This example applies the Deck Check Report template of the ib-check-deck skill, from the Pitch Agent plugin in Anthropic's anthropics/financial-services repository, to a hypothetical deck with three problems.

The first is a revenue figure that differs between two slides. The skill rates number mismatches across slides as Critical, meaning they must be fixed before client delivery, along with calculation errors, factual inaccuracies (names, titles, dates) and data contradicting the narrative. It goes under Number Consistency, one of two Critical subsections, and the entry names the issue and slides, lists each slide's value and recommends an action. The other subsection, Data-Narrative Alignment, would quote a claim, state the contradiction the data shows and recommend an action; this deck needs no such entry.

The second problem, a casual phrase, becomes a Language Polish entry under Important Issues, with issue type, slide, current text and suggested replacement. The third, a mismatched font, becomes a Formatting entry under Minor Issues, with issue type, slide, and a description and fix.

The Summary records the total and a count per severity.

```markdown
## Summary
- Total issues: 3
- Critical: 1 (number mismatches, factual errors)
- Important: 1 (narrative-data alignment, language)
- Minor: 1 (formatting)

## Critical Issues

### Number Consistency
1. **Revenue mismatch** (Slides 3, 8)
   - Slide 3: $120M
   - Slide 8: $125M
   - Action: Confirm the correct figure and use it on both slides

## Important Issues

### Language Polish
1. **Casual language** (Slide 5)
   - Current: "a ton of growth"
   - Suggested: "substantial growth"

## Minor Issues

### Formatting
1. **Font inconsistency** (Slide 9)
   - The title font differs from other slides; match it
```